**Design note: who owns which risk detection fix on a self-hosted Managed Agents server**

Our on-call engineer can diagnose most risk detection problems on the self-hosted Claude Managed Agents server but can't fix all of them alone. This note routes each one to an owner.

When risk detection is absent from the console, seven causes are possible, and we divide them as follows.

- *Architecture owner:* the server uses our own authorization service, or is set up for several tenants or to reject calls with no workspace. Risk detection is off in these setups.
- *Release owner:* the installed release doesn't include risk detection, or `risk_detection.serve` is `false`.
- *Network owner:* a proxy fails to pass `/cma-server/console/features` with the caller's `Authorization` header.
- *Database owner:* the new tables weren't applied, or the servers' role lacks privileges on them.

The privileges fix goes to the database owner because we run the migration ourselves, and it must run as the role that owns the tables. That person sets `CMA_STORE__MIGRATE_GRANT_TO` to the servers' role and runs this command:

```bash
cma-server migrate
```

The servers are restarted afterward.

Two further situations go to a console administrator. "Risk detection limit reached", sometimes with **Couldn't check any sessions**, means that the daily spend limit is used up. On-call can click **Run check** after the 12:00 AM UTC reset or wait for the daily check, and the administrator can select fewer agents to stay under the limit.

Paused agents are the other. Only an administrator can resume an agent that risk detection or an administrator paused. The administrator should also read the "Pause agents automatically" rule, since an agent that still meets it can be paused again by the next check.